To give Claude Managed Agents (beta) sessions OAuth access to an MCP server such as Slack's, store the token in a vault, the credential store that sessions attach. The stored record names the server in `mcp_server_url`, the token in `access_token`, its expiry in `expires_at`, and the token refresh details in `refresh`. Those keys, with `'type' => 'mcp_oauth'`, form the `auth` array that the PHP SDK sends through `$client->beta->vaults->credentials->create`. Here `$refresh` stands for an array with `token_endpoint`, `client_id`, `scope`, `refresh_token` and `token_endpoint_auth`.

```php
$credential = $client->beta->vaults->credentials->create(
    vaultID: $vault->id,
    displayName: "Alice's Slack",
    auth: [
        'type' => 'mcp_oauth',
        'mcp_server_url' => 'https://mcp.slack.com/mcp',
        'access_token' => 'xoxp-...',
        'expires_at' => '2026-04-15T00:00:00Z',
        'refresh' => $refresh,
    ],
);
```